A plant IT technician is migrating the file server over the weekend, and the shared folder where the nightly CSV exports land will be unreachable on Monday at 4am. She wants to know what the overnight production report will do without it. The morning-plant-pulse skill in the Claude for Manufacturing plugin, a reference implementation that is not actively maintained, covers this case in its degradation table. With no export folder, the skill tells Claude to run connector-only, using whatever connected systems the plant has, and to name every tab that could not be built. The rule it adds is "Never treat a missing tab as empty." On Monday the instruction is for the report to list each tab that had no source, so the supervisor can tell missing data apart from a shift where nothing happened.